`BetaConnectorRequest` is the object returned by Approve Connector Request in the beta Connectors API for Claude Enterprise. Its `type` is always `"connector_request"`. It gathers into one object the requests that the organization's current members made for a single directory connector. The object has no ID of its own and is addressed by `directory_connector.id`.